**Do I have to take a screenshot, save the file, and upload it whenever I want Claude to look at part of my Mac's screen?**

No. Claude Desktop on Mac has a feature called quick entry that captures the screenshot and attaches it for you. Double-tap the Option key (the default shortcut, once enabled) to open quick entry. A "Drag to take a screenshot" prompt appears next to your cursor. Click and drag over the area you want, and the screenshot is attached to your message to Claude. Capturing screenshots requires the macOS Screen recording permission, which you can review in System Settings > Privacy & Security. Quick entry needs macOS 12 or later, with Claude Desktop running.